**Agent finished while my client was offline**

*Laptop slept in the middle of a Claude Managed Agents reply. The screen shows half a paragraph of preview text, and the agent surely finished meanwhile. How do I get the rest?*

Follow the reconnect procedure: reopen the stream, and list the event history with `GET /v1/sessions/{session_id}/events`. The history includes any buffered events emitted while you were disconnected. One of them is the `agent.message` your preview was waiting for, which holds the full reply. Use it to replace the half paragraph.

You won't find the missed `event_delta` events there. Those incremental previews, part of the Managed Agents beta, are neither replayed nor stored. To preview later responses, pass `event_deltas[]` again on the reopened stream, since the opt-in applies per connection.